**Q: I'm watching a Managed Agents session that hands work to other agents. How do I notice when a new child thread appears, and which agent it's running?**

Look for `session.thread_created`. In the Claude API's Managed Agents beta, this event is emitted when a child thread is created, and it is written to the parent thread's output stream so that clients observing the session see the creation. Besides `id` and `processed_at` (when the thread was created), it carries:

- `agent_name`: the name of the callable agent the thread runs.
- `session_thread_id`: the public `sthr_` ID of the new thread.
- `workflow_run_id`: the identifier of the workflow run that created the thread, or `null` for any other thread.

To list these events for a session:

```
GET /v1/sessions/{session_id}/events?types[]=session.thread_created
```